**How to add another MCP tunnel stack with Helm without disturbing the one that's running**

Use these steps when a Claude Enterprise MCP tunnel stack named `mcp-tunnel` is already installed and you want a second Helm install beside it.

1. **Leave the first install as it is.** Its name is taken, and installing under `mcp-tunnel` again can replace the live stack.
2. **Pick a name that still contains `mcp-tunnel`.** `mcp-tunnel-3` is a suitable choice. A release name without that string changes the object names: the Deployment, Secret, and Job all begin with `<release-name>-mcp-tunnel`, and the documented commands no longer locate them.
3. **Move to a fresh directory.** The existing install's `values.yaml` and `rendered.yaml` stay intact when the new install's files go somewhere else.
4. **Apply the name in both Helm places.** `mcp-tunnel-3` becomes the release name and also the namespace.
5. **Expect the certificates under that name.** The Secret with the new install's certificates is called `mcp-tunnel-3` too. On Argo CD, the counterpart is that the setup component names the certificates' Secret after the Application.
6. **Keep substituting after setup ends.** Wherever a step or command says `mcp-tunnel`, write `mcp-tunnel-3` if you are working on the new install, whether during setup or in later work. Commands aimed at the first install keep `mcp-tunnel`.

The same substitution rule holds on the other tools, with different targets. Argo CD uses the new name for the Application and its namespace. Docker Compose uses it for the deployment directory that contains `docker-compose.yaml`, since that directory determines the Compose project's name.